# Troubleshooting: an admin-provisioned skill is missing in Claude for M365

**Applies to:** Claude Office add-ins deployed through Bedrock, Vertex AI, Foundry or an LLM gateway, with skills returned in a bootstrap endpoint's `skills` array.

Start in the add-in: select + at the bottom of the chat pane, then Skills, and read any note at the top of the list.

**The note names failed skills.** It lists up to three and counts the rest. No later skill from the array takes a failed skill's place. For each failure, your OpenTelemetry collector receives the warning `Bootstrap skill failed to load`. That record omits the skill's name, and its `reason` is now one of a fixed set of values, such as `http_error` or `sha256_mismatch`, where earlier add-in versions sent the error's text.

**The skill worked, then vanished after a reload.** A skill that fails to load falls back on the copy that the pane already had until a later load succeeds, and the note leaves such a skill out. That copy lives only in memory, so reloading the pane while the file still fails removes the skill until it loads.

**The note gives your organization's skill total.** The response held more than 200 different names, and Claude can use only 200. Look at `{your_url}/v1/logs` for `Bootstrap skill count exceeds cap — truncating`, where `count` is the number of different names and `cap` is 200. The record might be absent for the call that sets up a new connection.

**Every admin-provisioned skill is gone.** Check timing. Getting the user's Microsoft Entra token (if used) and receiving the response must fit in 10 seconds together. If the call overruns when the add-in loads on an existing connection, no such skills exist until a later call succeeds. A first-use test or one after sign-out won't reproduce this, because the call that sets up a new connection is exempt.